# Worked Example: One Elicitation Round Trip in MCP 2026-07-28

Elicitation lets a Model Context Protocol (MCP) server ask the user for input while it processes a request. In protocol version 2026-07-28 it follows the Multi Round-Trip Requests (MRTR) pattern, traced here for a `bookVacation` tool.

**Step 1.** The client sends `tools/call` with `id` 1. Its `params._meta` holds `"io.modelcontextprotocol/protocolVersion": "2026-07-28"`, `"io.modelcontextprotocol/clientInfo"` (a `name` and `version`) and `"io.modelcontextprotocol/clientCapabilities": { "elicitation": {} }`.

**Step 2.** Needing confirmation, the server answers with an `InputRequiredResult`. Its `inputRequests` field carries one or more `elicitation/create` requests; this one has a single form-mode request:

```json
{
  "jsonrpc": "2.0",
  "id": 1,
  "result": {
    "resultType": "input_required",
    "inputRequests": {
      "bookingConfirmation": {
        "method": "elicitation/create",
        "params": {
          "mode": "form",
          "message": "Please confirm your Barcelona vacation booking: flights June 15-22, beachfront hotel, total $3,000.",
          "requestedSchema": {
            "type": "object",
            "properties": {
              "confirmBooking": { "type": "boolean" }
            },
            "required": ["confirmBooking"]
          }
        }
      }
    },
    "requestState": "opaque-string-from-the-server",
    "_meta": {
      "io.modelcontextprotocol/serverInfo": {
        "name": "travel-server",
        "version": "1.0.0"
      }
    }
  }
}
```

The value `"input_required"` tells the client that the server cannot finish until more input arrives.

**Step 3.** Once the user has filled in the form, the client sends `tools/call` again with a new `id` (2), the same `name` and `arguments`, and the same kind of `_meta`. Two fields join `params`, with the answer filed under the server's own `bookingConfirmation` key and `requestState` returned exactly as received:

```json
{
  "inputResponses": {
    "bookingConfirmation": {
      "action": "accept",
      "content": { "confirmBooking": true }
    }
  },
  "requestState": "opaque-string-from-the-server"
}
```

**Step 4.** The server makes the booking and returns a `CallToolResult` for `id` 2. Its `resultType` is `"complete"`, which signals that the request completed successfully, and its `_meta` again includes `"io.modelcontextprotocol/serverInfo"`.